**Can Python variables survive between Claude API requests that use code execution, or does every call start with a blank interpreter?**

They can survive, under three conditions. The request must use `code_execution_20260120` or a later version of the code execution tool, it must use programmatic tool calling (where code running in the sandbox calls your request's other tools), and it must reuse the same container by passing back an earlier response's container ID. Python interpreter state, such as variable bindings, then persists from one request to the next.

Claude Haiku 4.5 is the exception. It accepts `code_execution_20260120` and `code_execution_20260521`, but programmatic tool calling and this state persistence aren't available on it, so those versions act like `code_execution_20250825` there.